The iOS native lifecycle of the Zoom Contact Center SDK, as confirmed by the contact-center samples validation in the partner-built Zoom plugin for Claude, has five steps. The app begins by setting this property:

```
ZoomCCInterface.sharedInstance().context
```

It then initializes the service with an item, uses `fetchUI` to present, and forwards app lifecycle callbacks to the SDK. For video reconnect, it uses the rejoin handler path.